**In which situations does the Claude SDK thread helper throw away the messages I passed to `send()`? I need to know when to keep my own copy.**

There are two cases with message threads (beta), and they call for different follow-ups.

1. **The call fails before a response starts**, for example with an API error. The helper drops the messages you gave to that call, so your application has to send them again.
2. **The response has `stop_reason: "refusal"`.** You still receive the response, but the helper doesn't keep the turn and takes back that call's messages. Send a rephrased message; the next turn starts a new thread.

After a refusal, messages staged with `thread.append(...)` or given at helper creation remain staged. The send method is `Send()` in Go and C# and `send_message()` in Ruby.